**Cross-tenant isolation for webhook subscriptions**

Cross-tenant isolation in the MCP Events Extension proposal (SEP-3415, 2026-10-05) comes from the makeup of the webhook subscription key. Besides the event `name` and its `arguments`, the key contains `principal` (the authenticated subject) and `delivery.url` (the callback address). As a result, two tenants that call `events/subscribe` with an identical `(name, arguments)` pair receive distinct subscriptions and don't share one.